The Binder Gauntlet back-test sent twenty-six public sequences through the screen described in Part 3 of `rubric.md`. That screen uses three structure-prediction setups: ESMFold2 in its fast single-sequence configuration, ESMFold2 in its full configuration with the target's alignment, and Protenix with the target's alignment. Each sequence was scored against the same 115-residue PD-L1 construct (UniProt Q9NZQ7, residues 18–132). The programs ran in accelerated open builds, and the back-tests page warns that other builds may give values differing in the second decimal.